Teachers using a worksheet generator want to see questions appear one by one, but Claude delivers the worksheet as input to a tool call and the preview stays blank until it is finished. The product runs on Claude Models on Google Cloud (Anthropic managed), the platform that Anthropic operates.

Fine-grained tool streaming addresses this wait, and it is generally available on this platform rather than in beta. The field involved is `eager_input_streaming`.

There is one pitfall to plan for. If a request carrying `eager_input_streaming` comes back with a 400 response, the field should be left off. For the worksheet generator that means a small guard: catch the 400, remove the field, and send the request again without it. Putting the field behind a configuration switch lets the developer turn it off for good where it is rejected.